**`user-profiles-2026-08-18` and `user-profiles-2026-09-04`**

`user-profiles-2026-08-18` and `user-profiles-2026-09-04` are older beta values for user profiles. As of version 2.18.0 (2026-12-07) of the Anthropic Python SDK, passing either one to the beta user profiles resource returned data in that older format. The SDK's types from that release do not describe the older format, since they follow the generally available resource's fields plus `policy_attestations`.